When a support team cannot diagnose a problem, lacks the access needed to work on it, or finds that it involves a custom implementation, the ticket has met a Complexity trigger for escalation. A confirmed bug awaiting a code fix, data that has been corrupted or lost, or infrastructure that needs investigation counts as a Technical trigger instead. These are two of six categories, alongside Impact, Business, Time and Pattern, defined by the customer-escalation skill in Anthropic's customer-support plugin, which lives in the anthropics/knowledge-work-plugins GitHub repository.